# How to ask Claude to continue a Resumable Messages turn without a token

Resumable Messages is a Claude Platform beta that a request enables with the header `resumption-2026-10-08`. An unfinished turn is normally resumed with a resumption token. When no usable token exists, one option is to keep the turn's complete blocks and send a new `user` message after them. For a request that enables Resumable Messages, the steps below take the place of what other features prescribe for the same stop.

Prepare the turn before sending the request.

1. **Answer the client tool calls.** Each `tool_use` block needs a `tool_result`, and these go at the start of the new `user` message. Skipped calls are the exception and need none. If the turn ended in a refusal, don't run the calls. Send error results for them.
2. **Drop unanswered server and MCP calls.** A `server_tool_use` or `mcp_tool_use` block is removed when two things are true: it has no result, and it isn't skipped.
3. **Drop dangling connector text.** A `connector_text` block stays only if a tool call or a `fallback` block follows it. Remove the others.
4. **Decide about the incomplete text.** On the supported models, for example claude-fable-5-2 or claude-haiku-5-5, Claude doesn't see the block that was cut off. If Claude should see it, copy its text into a `text` block placed last in the `assistant` message.

The prepared request then has this order: the earlier conversation, an `assistant` message with the remaining complete blocks and any copied text, and a `user` message that opens with the tool results and asks Claude to continue.